**As a non-admin on call, can I clear a pause that risk detection put on an agent? We run self-hosted Claude Managed Agents, and I see a Resume button mentioned in our notes.**

You can't. An automatic pause, meaning one that risk detection set rather than a person, can be lifted only by an administrator. **Resume** is the right control for your administrator to look for, since that is the name the server's console gives to unpausing.

Warn whoever lifts it that the result may be short-lived. The next risk detection check can pause the same agent again, so an agent that goes back to `active` is not guaranteed to stay there.